# Pairing session: first call to the Compliance API

**Priya:** I want to pull project and file data from the Compliance API. I tried the key our app already uses, the one beginning `sk-ant-api03-`, and it wasn't accepted.

**Tomas:** That's a Claude API key. Its job is authenticating calls to Claude models on the Claude API. The `/v1/compliance/*` endpoints don't take it.

**Priya:** So I opened Claude Console to make an Admin API key for our Claude Enterprise parent organization, and the parent isn't in the list. Is my account missing something?

**Tomas:** No, it never appears there. The parent centralizes identity for the linked organizations and runs no workloads of its own. Claude Console only shows the Claude Console organizations linked under it.

**Priya:** Should I pick one of those and create the key there?

**Tomas:** Not for this task. A Console Admin API key is the route to the Activity Feed, the log of organization activity. Projects and files are content, and that calls for a Compliance Access Key, which the primary owner or an organization owner creates in claude.ai. It gives full access: the Activity Feed plus chats, files, projects, sessions, users, organization metadata and organization settings.

**Priya:** A friend's company has only a Claude Console organization, with no parent. Could they build the same thing?

**Tomas:** They couldn't. A standalone Claude Console organization can't create a Compliance Access Key, so the content endpoints aren't available to it.